An unpinned plugin in the Claude Enterprise Plugins API is one with no fixed served version, so a version uploaded to it is normally served to members the moment it is stored. That carries a risk when content scanning is on: members can lose the plugin. The scan may not have finished when the upload response arrives, and the version object can then contain:

```json
"content_scan": { "status": "processing", "assessment": null, "reason": null }
```